After a one-line model swap from `claude-haiku-5-5` to `claude-sonnet-5-6`, a podcast platform's episode tagger fails every request with a 400 error. The request still contains this setting, which makes a tool call mandatory:

```json
{
  "tool_choice": { "type": "any" }
}
```

In the Claude Messages API, the `tool_choice` types `any` (call one of the provided tools) and `tool` (call the named tool) are forced calls. Claude Haiku 5.5 accepts them. These models do not, and return a 400 error for either type:

- Claude Fable 5.2 and Claude Fable 5.1
- Claude Mythos 5.2 and Claude Mythos 5.1
- Claude Opus 5.6 and Claude Opus 5.5
- Claude Sonnet 5.6 and Claude Sonnet 5.5

Dropping back to Claude Sonnet 5.5 would therefore not clear the error. On Claude Sonnet 5.6, the tagger leaves `tool_choice` at `auto`, says in the prompt when to use the tool, and checks each response for a `tool_use` block.